Curious about the long string at the bottom of a response, Renzo decoded it, saw what looked like a timestamp, and began building his own strings to jump ahead through his company's Claude projects. A reviewer flags the trick as fragile.

The response of the Compliance API's List projects endpoint, `GET /v1/compliance/apps/projects`, has three top-level fields. `data` holds the projects, `has_more` says whether more records exist beyond the current result set, and `next_page` is a string or null. To get the following page, Renzo sends the `next_page` value back unchanged as the `page` query parameter of his next request.

The token is opaque. Clients should not parse or interpret its contents, because the format may change without notice. Renzo removes the decoding code and simply forwards whatever `next_page` contains.